Priya maintains a Model Context Protocol (MCP) server for a bike-rental shop. Customers ask an AI assistant for available bikes and get long text lists, and she wants them to see a clickable picker instead.

MCP Apps fits her goal. It is an extension to MCP that lets servers deliver interactive user interfaces to hosts, the MCP-enabled applications that display them. It was proposed in SEP-1865, created 2025-11-21 on the Extensions Track, following the extension approach of SEP-1724, and the proposal has Final status.

Under that design, Priya declares the picker as a UI resource with the `ui://` URI scheme and references it from a tool's metadata. The extension is optional, so client and server must negotiate it explicitly. SEP-1865 is a historical record, so she should take exact requirements from the current MCP specification and its changelog.